Choosing both the planning model and the executing model

Marta, a freelance mobile developer, has been switching models by hand: a stronger one while she works out an approach, a lighter one while the edits get made. She also wants to fix the exact version used in each phase.

Claude Code's `opusplan` alias does the switching, using `opus` during Plan Mode and `sonnet` for execution. Two environment variables set the versions. `ANTHROPIC_DEFAULT_OPUS_MODEL` supplies the model for `opusplan` while Plan Mode is active, and `ANTHROPIC_DEFAULT_SONNET_MODEL` supplies it when Plan Mode is not active.

```bash
export ANTHROPIC_DEFAULT_OPUS_MODEL='claude-opus-4-8'
export ANTHROPIC_DEFAULT_SONNET_MODEL='claude-sonnet-5'
claude --model opusplan
```

Here planning runs on Opus 4.8 and execution on Sonnet 5. The same variables also define the plain `opus` and `sonnet` aliases, so selecting either of those gives Marta these versions too. Values must be full model names or the provider's equivalent identifier.